The `agent` argument of `client.beta.sessions.create` (Python SDK, Claude Managed Agents beta) selects a version as well as an agent, since agents are versioned resources. A bare ID string yields the latest version, while an object fixes the version. Here `agent` and `environment` were created earlier.

```python
# latest version
session = client.beta.sessions.create(
    agent=agent.id,
    environment_id=environment.id,
)

# pinned to version 1
pinned_session = client.beta.sessions.create(
    agent={"type": "agent", "id": agent.id, "version": 1},
    environment_id=environment.id,
)
```

Most standard session samples need changes on Amazon Bedrock.